Lookups of Claude rate limit groups can break in three ways. Anthropic may move a model to another group, which alters the entry's `models` list. The group's label may be changed, or be absent because the entry isn't a `model_group`, which defeats a match on `group.display_name` values like `Claude Sonnet 4.x`. A second organization returns a different top-level `id` for its entry. For these reasons, code that uses the Admin API's Rate Limits API should key on `group.id` and on none of those three fields.